An administrator at a company with an Enterprise setup for Claude has three items on his list for an internal admin tool: see what activity is happening, fetch a particular chat, and remove a chat. He had assumed each would need its own workaround, such as asking employees to forward or clean up conversations by hand.

The Compliance API lines up with all three. It provides an Enterprise activity feed, chat retrieval and chat deletion. The feed addresses his first item, retrieval the second and deletion the third, so he can design the tool around one API. In Claude Academy's AI-native SDLC playbook, the Compliance API appears near the end of the platform team's rough rollout order, after monitoring and the analytics dashboard and before the security model.